Founders who want time with Anthropic's Applied AI team can book virtual office hours with it if their company belongs to the right program. Anthropic described this option on October 6, 2026 as one piece of a support system for growing a business. The office hours are open to members of Claude Startups, the program for founders who build on Claude.